Whether HIPAA is enabled decides the starting state of Claude Cowork in a Team or Enterprise organization. With HIPAA enabled, Cowork starts off and stays off until an Owner turns it on under Organization settings > Cowork. In other Team and Enterprise organizations it starts on, and switching it off is a manual step taken by an owner.